A visiting designer reviewed a theme change and approved it, yet the pull request still shows that an approval is missing. Her login is named in the team's policy, but she can only read the repository.

In the Claude Approvals policy file, `.claude/approvals.yml`, accounts are named with a people list, and only accounts with write access to the repository count. Naming her login isn't enough until she has write access.

A people list goes in one of two places: as a set's `from` under `seats`, which says who counts toward approval, or under `findings`, which says who may close a classifier's finding. It is written as one item or as a list in brackets:

```yaml
# in a rule's verdict
      seats:
        - { count: 1, from: acme/payments }
        - { count: 1, from: [ana-acme, acme/security] }
```

The first set uses one item, and the second uses a bracketed list.